**No log requests to the Auto mode classifier model**

Missing requests to your chosen classifier model in provider or gateway logs don't always signal a fault in Claude Desktop on 3P. The test that should produce them starts with quitting and reopening the app. Next comes an Auto mode session on a different model from the configured one, in which Claude calls a connector tool; choose **Continue** if Code offers **Stop** and **Continue**. When the logs still show nothing for that model, the provider may have reviewed the action itself, an expected result. The evidence is a `verdict` line from that test in the diagnostic report's `cli-diagnostics-log.txt`.